**Every citation repeats a passage from my document. Doesn't that inflate my output token count on the Claude API?**

It doesn't. When you enable citations on a `document` block, each citation includes a `cited_text` field holding the exact passage being cited, and that field is excluded from output tokens. This holds for the citation formats of all three document types: plain text, PDF and custom content. The API extracts `cited_text` directly. If your current approach is to prompt Claude to write out direct quotes in its answer, moving to the citations feature might reduce costs for this reason, and it also gives more reliable citations.